**Troubleshooting: a Claude Managed Agents tool call came back with `evaluated_permission: "deny"`**

*Symptom.* A tool-use event in a Claude Managed Agents session has `"deny"` in `evaluated_permission`, the field that records the result of the permission check.

*Diagnosis.* Look at the event's `evaluation` object, which names the policy behind the outcome and, under the `auto` policy, carries a `reason_code`. Three cases are distinct.

**The reason code is `high_risk`.** The object reads `{"type": "auto", "evaluated_permission": {"type": "deny", "reason_code": "high_risk"}}`. The server assessed the call, rated it high-risk and refused it. A `bash` call with the input `{"command": "rm -rf /workspace/reports"}` is an example of an event that carries this result.

**The reason code is `indeterminate`.** The object reads `{"type": "auto", "evaluated_permission": {"type": "deny", "reason_code": "indeterminate"}}`. Here the server came to no determination and also did not hold the call for approval. That can happen, for example, when the organization has run out of credits or has reached a spend limit, so check those before concluding that the input was the problem. The same code also appears with `ask`, where the call is paused for you, so read the outcome along with the code.

**There is no `evaluation` object.** The agent named a tool that isn't enabled in the session. The server denies such a call without evaluating any policy, which leaves nothing to report. Compare the event's tool name with the tools you enabled.

*Reporting the problem.* Treat `reason_code` as a value for your client to branch on and to store in audit records. It is not wording meant for end users, so write your own message for each case.